How many requests does it take to get a brand-new Claude add-on live? A developer at a telecom operator, automating the release of a support-ticket triage helper, has planned three steps: register it, attach the files, then mark that build as current.

With the Plugins API, one request covers all three. `POST /v1/organizations/plugins` creates an organization-owned plugin along with its first version, and that version becomes the served version, meaning the one members receive. The response is the plugin object, which includes its `id` and `served_version_id`.

The call requires an Enterprise Admin API key with the `write:plugins` scope, and the uploaded files must satisfy the Plugins API's upload requirements or the request returns `400`. The API is open to Claude Enterprise organizations only, not to Claude Platform (Claude Console) organizations or organizations with HIPAA readiness enabled.